**Checklist for a 403 on Claude Models on Google Cloud (Anthropic managed)**

A 403 on this platform should be read with one fact in mind: Google Cloud checks every request before forwarding it to Anthropic. Work through three items:

1. Confirm that `claude.googleapis.com` is enabled on your project.
2. Confirm that the caller's IAM role allows the request.
3. If the error says `Permission 'UNKNOWN' denied`, inspect the request's path. Google Cloud doesn't offer that route, so no IAM role will fix it.